Kwame, on call for a code-review service, wrote an alert for turns that fail because the API is at capacity. It checks the assistant message's `error` for `'overloaded'` and has never fired, even after turns ended on HTTP 529 responses.

He is looking for the value in the wrong place. In the TypeScript Agent SDK, the `SDKAssistantMessageError` values map to these cases:

- `'overloaded'` appears on `api_retry` events when the API returns a 529 because the server is at capacity.
- `'server_error'` is what the assistant message carries when an HTTP 529 ends the turn.
- `'rate_limit'` is a 429 against your own quota.

Kwame should watch `api_retry` events for `'overloaded'`, check the assistant message's `error` for `'server_error'` to catch turns ended by a 529, and count `'rate_limit'` separately as a quota problem.